To say which Plugin and whose setting should be deleted, a Claude Enterprise caller of the Plugins API fills in two segments of the URL. An ID starting with `plugin_` identifies the Plugin. After it comes either `organization`, written literally, for the organization-wide setting, or an ID starting with `rbac_group_` for the setting of one RBAC Group. These segments are the path parameters `plugin_id` and `target` of the Remove Plugin Installation Setting endpoint:

```
DELETE /v1/organizations/plugins/{plugin_id}/installation_settings/{target}
```